Picture an agent in Claude Managed Agents that receives a data file, analyzes it and saves a chart. The developer first has to upload the data file so that it can be used as a session resource. Afterwards, the chart has to be retrieved from `/mnt/session/outputs/`, the directory where the agent wrote it. A single interface covers both needs: the Files API, reached over HTTP at `/v1/files` or through the SDK's beta methods such as `client.beta.files.upload` and `client.beta.files.download`.